A cloud administrator's company reaches Claude through Amazon Bedrock. To get Claude Code authenticated inside each team's Docker development environment, engineers have been mapping the credential files from their laptops into it, and she wants a cleaner standard.

For Claude Code in a dev container, an isolated environment shared by a team, the recommended approach leaves those host files unmounted. Claude Code uses cloud provider credentials when the provider is Amazon Bedrock, Google Cloud's Agent Platform or Microsoft Foundry, and there are three ways to deliver them. Engineers can set environment variables through the `containerEnv` object in `devcontainer.json`, use a Codespaces secret, or rely on the cloud's workload identity.

She removes the credential mounts from the shared configuration, picks whichever of the three fits each team, and has engineers rebuild and run `claude` in the container's terminal.